Which lines are the task, which are background, and which are the text that changes on every call? A mixed prompt sent to the Claude API should leave no doubt, and labeling each kind of content lowers the chance of a misreading.

```xml
<instructions>List the action items in the notes.</instructions>
<context>The notes come from a weekly planning meeting.</context>
<input>{{MEETING_NOTES}}</input>
```

With this layout, current Claude models such as Claude Haiku 4.5 and Claude 4.6 and later can parse instructions, context, examples and variable inputs without ambiguity. The labels doing the work are XML tags, one per content type.